Under adaptive thinking in the Claude Messages API, Claude determines whether to think before answering. A request selects this mode with `"type": "adaptive"` in its `thinking` parameter, for example on `claude-opus-5-6`:

```python
thinking={"type": "adaptive", "display": "summarized"}
```

That line, in Anthropic Python SDK syntax, makes thinking available without guaranteeing it. A thinking block, the content block that holds reasoning, streams ahead of the text only when Claude thinks. Stream handlers need to work correctly whether or not such a block is part of the response.